# Self-test: the numbers behind Claude's tool search tool

Tool search is a server-side tool for the Claude Messages API. Tools marked `defer_loading: true` stay out of the context window until Claude finds them by searching names, descriptions, argument names and argument descriptions. Cover each answer and try to recall it first.

**1. A platform team wants to send 12,000 deferred tools in one request. Is that within the limit?**
No. One request may hold up to 10,000 definitions with `defer_loading: true`, so this catalog is 2,000 over.

**2. Claude searches without setting `limit`, and 30 tools match. How many references come back?**
Five at most, which is the default cap for a single search.

**3. Who can raise or lower that cap, and how far?**
Claude can, by putting `limit` in its search input. Any integer from 1 through 10,000 is valid.

**4. How long may the search text be?**
That depends on the variant. A regex pattern may run to 200 characters, and a BM25 query may run to 500.

**5. What happens when a regex pattern is 240 characters long?**
The search fails inside an HTTP 200 response. The `tool_search_tool_result` block carries a `tool_search_tool_result_error` with the `error_code` `invalid_tool_input`.

**6. The team would like to run the same catalog over many prompts through the Message Batches API. Must it drop tool search?**
It does not have to. The tool search tool can be included in batch requests.